Scoping shell access to a single program in a Claude Code slash command is done with a pattern that names the program: `Bash(git:*)` for git, `Bash(npm:*)` and `Bash(jest:*)` for test runs, `Bash(kubectl:*)` for a cluster. These patterns can be mixed with plain tool names like `Read` or `Grep`, separated by commas. The list goes in the YAML frontmatter field `allowed-tools`, as the example commands in the command-development skill of the plugin-dev plugin show. The `/test-file` example sets:

```markdown
allowed-tools: Bash(npm:*), Bash(jest:*)
```